To finish quickly, an engineer on a product-review summarizer returns each page's full HTML source whenever Claude asks to read it. One shop's markup turns out to include invisible text addressed to AI agents, and that text went straight into the conversation.

The fix lies in how the executor, the application code that runs Claude's calls, answers reads for the browser use tool (`browser_toolset_20260801` on the Claude API). Page reads, such as the output of the `read_page` member, should be built from what the page renders: the accessibility tree or the visible text. Raw DOM source should not be the basis, because it lets hidden text reach Claude.

A read built from the accessibility tree looks like this:

```text
link "Pricing" [ref_5]
button "Search" [ref_4]
```

Visible content remains untrusted input, but the hidden instructions are left out.